Two to four pages is the target for most small-business proposals, with two exceptions. One page can be enough for routine work sold to a repeat customer, since someone who has bought the job six times should not be made to read a full proposal. In the other direction, a request for proposal (RFP) dictates the length of its response, because complying matters more than being brief and limits on pages are usually mandated. These guidelines come from the proposal-builder skill in Anthropic's Small Business plugin.